**A planning conversation about a language-tutor app for iPhone and Mac**

Priya was scoping an app that would call the Claude API straight from the device, and she asked Tomás how it should authenticate.

Tomás started with the full menu. "Claude Platform gives you four approaches to weigh: API keys, App Attest, Workload Identity Federation and CLI sign-in. App Attest is the one made for iOS and macOS apps calling Claude from the device. Usage bills to our workspace, the app ships no API key, and we run no proxy."

She wanted to know where the code goes.

"In Swift, inside Claude for Foundation Models, which is Claude Platform's library for Apple Foundation Models. You add the **App Attest** capability under **Signing & Capabilities** in Xcode, then hand the package our client ID through `.appAttest(clientID:)`. The package runs the attestation and fetches new tokens itself, so we write no attestation code. Budget for change, though: it's in beta, it requires the OS 27 betas, and its APIs might shift during the beta."

"And the client ID comes from where?"

"From an app integration in the Claude Console. Someone with the admin role in our organization opens **App integrations**, names it, picks the workspace to bill, and enters our Apple Developer Team ID and bundle IDs, up to 32 of them. The `clid_...` value appears on the **Overview** tab."

Priya asked what could trip them up. Tomás named three things. The integration's workspace can't be changed later. App Attest doesn't work in a workspace that has Anthropic Human Review turned off. The tokens carry no end-user identity, so tracking each learner's lessons is the app's own job.